**I exported `AWS_REGION`, but my Java app for Claude Platform on AWS acts as if it weren't set. Doesn't the SDK always read environment variables?**

The Java SDK doesn't do so unprompted. `AwsBackend`, its beta entry point for Claude Platform on AWS, reads the environment only when you call `AwsBackend.fromEnv()`. If your code skips that call, the exported variable is not consulted, and you have to set the region yourself with `.region()`. Calling `AwsBackend.fromEnv()` hands the lookup to the default AWS Region provider chain from the AWS SDK for Java. Besides the environment, that chain checks your AWS config file and EC2 instance metadata, so a region can also be found in either of those places.